**Diagnosing three surprises with a Compliance API key**

These cases involve an Enterprise Admin API key that holds Compliance API scopes, the permissions for reading and deleting data through that API.

**Symptom: a chat was deleted, yet a Claude Docs document from it still exists.**
This is the defined behavior of `delete:compliance_user_data`. A Claude Docs document is a code artifact, and deleting a chat removes its other artifacts while leaving code artifacts in place. Delete the code artifact separately; the same scope allows that, as it does for files, projects, and project documents.

**Symptom: none of the key's scopes seem to have any effect.**
Check whether the Compliance API is on. All four of its scopes depend on that: `read:compliance_activities` for the Activity Feed, `read:compliance_user_data`, `read:compliance_org_data`, and `delete:compliance_user_data`.

**Symptom: the key can delete chats but cannot read them first.**
The delete scope does not cover read endpoints. Reading chats takes `read:compliance_user_data`. Selecting it also lets the key read files, projects, artifacts, session transcripts, organization users, group members, and user preferences, the last of which is in beta.

**Who can fix a missing scope.** An organization owner can select a Compliance API scope such as `read:compliance_user_data` without help, as long as the key is for their own organization. If the fix calls for a key for a different organization, or for a scope from another API such as `read:members`, the organization owner must ask the primary owner, who can select any scope.